**Q: Adding a marketplace in Claude Code failed with "It is not exactly the reserved name it appears to be." A colleague's error quoted their marketplace's name, but mine doesn't. Is this a different problem?**

It is the same refusal. Claude Code rejects a plugin marketplace whose name is another spelling of a reserved name. When the name would need shell quoting, the add-time message takes this form:

```text
This marketplace's name is another spelling of "<reserved>", a reserved marketplace name. It is not exactly the reserved name it appears to be.
```

The other form quotes the offending name, as in `"claude.code.plugins" is another spelling of "claude-code-plugins"`. The fix for both is to rename the marketplace so that it doesn't spell a reserved name, then add it again.